After heavy traffic uses up an organization's rate limit capacity on the Claude API, there is no fixed reset time to wait for. Capacity flows back on an ongoing basis and stops growing once it hits the organization's maximum limit. This steady refill, as opposed to a counter cleared on a schedule, comes from the rate limiting approach the API uses: the token bucket algorithm.